**An attach fails because the workspace can't move to your storage**

Creating a workspace with the bucket already attached is the remedy when an Admin API attach fails and its `message` says the workspace can't move to your own storage. Where the attach succeeds, it moves the existing workspace to Enterprise Frontier Safeguards (beta). Claude Console users on Claude Platform on AWS start with a new workspace, choosing the **Enterprise Frontier Safeguards** card and their Amazon S3 bucket as they create it. These paths apply to workspaces and organizations on Legacy Zero Data Retention (ZDR).